**Can we disable our EFS key for an hour as a drill without customers noticing?**

*We offer Claude models on Google Cloud to our customers and want to rehearse cutting off access to stored data.*

They would notice. With Enterprise Frontier Safeguards (EFS, in beta, or Preview on Google Cloud), disabling your own encryption key cuts off access to the records, which are the encrypted copies of prompts and responses, and it also stops your end customers' requests.

The drill would cover only part of the bucket, too. Safety Cases and the readable text copies of flagged prompts and responses aren't protected by your key. They rely on the bucket's own encryption.

Bringing a key is optional in EFS. The reason to create one is that ability to cut off access to the encrypted records.